**New to this. Do I have to type in the Mantle URL when I add a Mantle upstream to the Claude apps gateway?**

No. Set the required `region` field and the gateway builds the address for Amazon Bedrock's Mantle endpoint itself, following the pattern `https://bedrock-mantle.<region>.api.aws/anthropic`. With `region: us-east-1`, requests go to `https://bedrock-mantle.us-east-1.api.aws/anthropic`.

```yaml
upstreams:
  - provider: mantle
    region: us-east-1
    models: [claude-haiku-4-5]
    auth: {}
```

To use a different address, add the optional `base_url` field, which replaces the derived endpoint. Keep the `/anthropic` path at the end of the URL you supply. The `mantle` provider works only when every gateway replica runs Claude Code v2.1.283 or later.